One server certificate in the quickstart for MCP tunnels, a research preview on Claude Platform, has to cover the tunnel domain as well as its wildcard form. The quickstart achieves this with a three-line extensions file, shown here with the bash variable that holds the tunnel's Domain:

```text
subjectAltName = DNS:${TUNNEL_DOMAIN},DNS:*.${TUNNEL_DOMAIN}
authorityKeyIdentifier = keyid,issuer
extendedKeyUsage = serverAuth
```

OpenSSL receives the file through `-extfile` when the developer's certificate authority signs the certificate. Its path is `data/tls.ext`.